A graduate student maintaining a forecasting workflow has two worries: a slow re-run of the simulation, and a parameter that silently drops out of the documentation.

The process in the sim_finalize prompt of the Clinical Trial Forecast skill (anthropics/life-sciences) handles both. When Claude re-runs the model through `finalize.py`, it records the runtime, and any run that may take over 4 minutes goes in the background with `bg.py`, with the step continuing in a later part. After the JSON files and figures exist, Claude runs two completeness checks before writing `finalize_log.txt`. It confirms, using grep, that every parameter id in `params.json` appears in `parameter_metadata.json`, the table describing each parameter. It also confirms that every stage's `params_used` in `flow.json`, the list of simulation stages, refers to parameters that exist.